**Who fixes a refused marketplace name, and what users do next**

When Claude Code refuses a marketplace's name as impersonating an official Anthropic one, and the marketplace isn't declared inline in a settings file, the fix starts with whoever publishes it. That person changes the name in `marketplace.json`. Users who want to keep the marketplace don't need to remove it. They wait for the rename and afterwards run `claude plugin marketplace update <name>`.